**What a delivery error does and doesn't reveal**

When the Claude API fails to deliver spans to a telemetry destination (an organization's OpenTelemetry endpoint), it records a short description without the collector's response body, header values, network addresses or TLS details. A 503 answer appears as `HTTP error (status 503)` and a 301 as `redirect (status 301)`. Other examples include `timeout`, `connection failure`, `TLS failure` and `temporary DNS failure`. A nonexistent hostname and a non-publicly-routable address produce the same text, `invalid address`. The field carrying this description is `delivery_health.traces.last_error`.